**Can I use a Claude Tag block entry to stop git pushes to GitHub or turn off web search?**

Neither works with a domain entry in an Anthropic-hosted environment. Git operations on GitHub and GitHub API requests are decided by the repositories that Claude can use, so that is where you adjust access. Web search runs on Anthropic's servers, which puts it beyond every network setting, domain entries included. Allow and block entries in a Bundle affect only requests passing through Agent Proxy, and these two categories aren't among the requests they allow or refuse. The entries come from the Claude Tag API, currently in beta for Claude Enterprise organizations only.